**Is there a ceiling on how many cron-scheduled agents one org can have on Claude Managed Agents?**

Yes. An organization can have at most 1000 scheduled deployments. A scheduled deployment is the Managed Agents object (beta header `managed-agents-2026-04-01`) that runs an agent on a recurring cron schedule and creates a session each time it fires. The maximum is counted per organization, so nightly triage jobs, weekly scans and hourly monitors all draw on the same allowance of 1000. If your workload needs more than that, contact Anthropic support.